**I asked for hourly usage from 10:43 to 15:43 UTC, but the response starts at 10:00 and stops at 15:00. What happened to my minutes?**

The Usage and Cost Analytics API (beta) rounds both ends of the range down to a UTC bucket boundary. With `time_bucket_width=1h`, the parameter that selects hourly buckets, a `starting_at` of `2026-09-01T10:43:00Z` is treated as `2026-09-01T10:00:00Z`. An `ending_at` of `2026-09-01T15:43:00Z` is treated as `2026-09-01T15:00:00Z`. The response covers 10:00 to 15:00 UTC, so it includes 43 earlier minutes and drops the last 43.

Removing the bucket doesn't restore minute precision: when `time_bucket_width` isn't set, both timestamps round down to the hour. To include the 15:00 hour in an hourly query, set `ending_at` to `2026-09-01T16:00:00Z`.